Felix operates the machines that run his company's Claude Code cloud sessions in-house. He has fixed the set of tool connections on those hosts, yet he notices one server he never listed, and it offers only tools for working with repositories.

That server is `claude-code-remote`. On a self-hosted runner with Claude Code v2.1.301 or later, it is one of the MCP servers that still load when `managed-mcp.json` is deployed, the file that otherwise gives an administrator exclusive control over servers. It loads in a reduced form, with only its repository tools. Felix doesn't need to treat its presence as a failed deployment, and he shouldn't expect its other tools to be there. The exception applies to self-hosted runners at that version or newer, so he should check the Claude Code version on each host when comparing behavior.